**The Jobber plugin's tool set**

The Jobber plugin for Claude lists 20 tools on its marketplace page, and their names sort into four groups by prefix. Three begin with `create_`, seven with `get_`, seven with `search_`, and three with `update_`. One example from each group, in that order, is `create_client`, `get_invoice`, `search_jobs`, and `update_request`. The rest of each name gives the kind of Jobber record involved, such as a client, an invoice, or a job.